**Q: I administer our Voltn setup. I assume the Claude connector runs on one shared account with broad rights. Is that how it works?**

That assumption is mistaken. According to the Voltn connector's listing in the Claude marketplace, each user signs in with their own Voltn account through OAuth. The listing also states that every action runs with that user's existing permissions. In other words, what Claude does in Voltn on a person's behalf is governed by the rights that person already holds on the platform. Voltn, a European file sharing and collaboration platform, is described there as "Security by design", and per-user sign-in is the first point under that heading.